On her first day at a logistics startup, a junior engineer named Priyanka is told to add Claude to a TypeScript service, using the company's Google Cloud setup. Her editor flags the import of `AnthropicGoogleCloud` as unresolved, because nothing in the project provides it yet.

She needs the Anthropic SDK for Claude Models on Google Cloud (Anthropic managed), the TypeScript library for the first-party Claude API served through Google Cloud. It is published on npm as `@anthropic-ai/google-cloud-sdk`, and one command adds it to the project:

```bash
npm install @anthropic-ai/google-cloud-sdk
```

After the install, the client class can be imported from that same package name:

```ts
import { AnthropicGoogleCloud } from '@anthropic-ai/google-cloud-sdk';
```